While building an agent for greenhouse climate software, a developer wrote handlers for `double_click` and `left_click_drag` "for later," figuring they would stay dormant. During a demo, Claude dragged a humidity slider and nobody was asked first.

Two defaults of the computer toolset (beta, Claude Python and TypeScript SDKs) explain it. First, each computer tool that the driver implements is on by default; the driver is the code the developer supplies to operate the desktop. Second, the SDK never prompts anybody by itself. It runs whichever calls the `confirm` callable approves, and when no `confirm` is passed it runs all of them, every click included. This driver had no keyboard tools, so nothing forced a `confirm` at construction. The fix is to supply one:

```python
from anthropic.tools.computer import BetaComputerConfirmContext

def confirm(context: BetaComputerConfirmContext) -> bool:
    return ask_user(f'Allow "{context.member}"?')  # ask_user is your own function

desktop = MyDesktop(display, confirm=confirm)  # your driver and desktop object
```